If the Claude Console refuses your bucket, connecting a different one should wait until you've contacted your Anthropic account team. The same team comes first when you want to move buckets, and before saving when the **Safety Case and Transcript storage** setting is missing. With Enterprise Frontier Safeguards, in beta on Claude Models on Google Cloud (Anthropic managed), a Cloud Storage bucket that a workspace uses is tied to the organization, and deleting its storage destination is no longer possible. Plan as though that tie is permanent.